`CLAUDE_CODE_OVERLOADED_RETRY_MAX_DELAY_MS` is a Claude Code environment variable added in version 2.1.296 (October 9, 2026). It concerns requests that come back as overloaded, with status 529. Claude Code retries such requests with a backoff, a wait between attempts, and this variable sets a longer maximum delay for that backoff.